**Q: I'm new to generating spreadsheets with code. In what order does the dcf-model skill in Anthropic's financial-services repository say to put things on the sheet?**

Layout comes before formulas. The skill has Claude begin a Discounted Cash Flow model by defining the row position of every section, before any formula is written. All headers and labels are then written first, and all section dividers and blank rows go in second. Only after that are the formulas written, using the row positions that are now locked. The last instruction in this part of the skill is to test formulas immediately after creating them.